Whenever a hobbyist's birdwatching journal misbehaves on a friend's computer, the first question is which release of the Claude library that computer has. So far the answer has come from a text file that the hobbyist updates by hand and often forgets.

The Anthropic Python SDK already reports this about itself. The attribute `anthropic.__version__` holds the version of the package being used at runtime, so the journal can print it on startup:

```python
import anthropic

print(anthropic.__version__)
```

Because the value comes from the running program, it describes the copy of the SDK that is actually in use on the friend's machine. The major version in the output is informative too: the SDK's requests use the Claude API version that was current when that major version was released. The hand-kept text file can be deleted.